**`limit` and `page` on the user preferences endpoint**

`limit` and `page` paginate the Claude Compliance API endpoint `GET /v1/compliance/organizations/{org_uuid}/user_preferences` (beta, Claude Enterprise only). `limit` defaults to 20 and has a maximum of 100. The `next_page` token from a response goes back unchanged as `page`. Each page request must also repeat the same values for `include_unset`, which lists every current member when `true`, and `user_ids[]`, which narrows the list to given members. Otherwise the call returns 400 Bad Request.